**Confirming that a Claude Desktop on 3P deployment took effect**

Whether Claude Desktop is actually in third-party mode is recorded in `deployment-mode.txt`. Whether the inference provider settings are valid and complete appears in `provider-status.txt`. The origin of the configuration and the configured or default value of every key are in `managed-config.txt`, which redacts secrets and lists items the app could not parse under `Parse errors`. All three sit in one `.zip`, saved on a device configured for Claude Desktop on third-party (3P) by clicking **Export to file** after choosing **Help → Troubleshooting → Generate Diagnostic Report**.